A zero in Square's stock data should not be taken at face value right away, because inventory tracking in Square is often switched on only in part. Confirming which items really carry counts comes first. This caution is part of the inventory-planner skill in Anthropic's Small Business plugin, which reads stock from Square's item catalog inventory counts and derives sales from Square transactions.